Seeing Asana among the things Claude says it can access is the sign that the connection is live. To get that list in Claude Tag, post this message in a new thread:

```text
@Claude what can you access from this channel?
```

The channel has to be one where the connector is on. Admins use this check to confirm the Asana connector after saving it in Claude Tag's settings.